All that a genealogy-research app logs from a failed credential renewal is the error code, and today it reads `unauthorized_client`. The developer can't tell what broke.

The missing detail is probably in the response. The app charges each family-history society through Linked billing in Claude Platform OAuth, which is a Beta Service. When a refresh at `auth.claude.com` gets `unauthorized_client`, the `error_description` field usually names the cause, such as a missing default workspace or `offline_access` no longer being on the app. Nothing was revoked, so the developer should log that field, fix the cause, and send the same refresh token again.

One cause can't be cleared by resending. If the operator service account, the app's own identity for calling Claude, was changed or archived, every refresh of a working token gets `unauthorized_client`, and sending again can't help.